Tomás builds a fitness coaching app whose live classes run on Zoom Video SDK sessions rather than regular Zoom meetings. He wants his backend to learn when a class stream is ready and when it finishes, and the meeting events he read about don't match his setup.

Video SDK has its own pair of RTMS events. According to the RTMS webhooks reference in the Zoom plugin, a partner-built plugin in anthropics/knowledge-work-plugins, he should open his Video SDK app settings in Zoom Marketplace and add an Event Subscription for two events:

- `session.rtms_started`, sent when the RTMS stream is ready for a Video SDK session
- `session.rtms_stopped`, sent when the RTMS stream ends for that session

The subscription lives on a Video SDK App, since RTMS for Video SDK requires that app type and not a General App.